**OCSF event stream in openshell-policy**

The openshell-policy reference, at `managed-agents/self-hosted-sandboxes/openshell-policy` in the anthropics/claude-quickstarts repository, runs the tools of Claude Managed Agents sessions in NVIDIA OpenShell sandboxes. Every sandbox has a supervisor, and each supervisor streams its decisions to the OpenShell gateway as OCSF events written in OpenShell's one-line shorthand:

```
NET:OPEN [INFO] ALLOWED /usr/bin/curl(58) -> example.com:443 [policy:curl_example_com_get engine:opa]
HTTP:GET [INFO] ALLOWED GET http://example.com/ [policy:curl_example_com_get engine:l7]
```

The first line records a connection by binary, process id, host and port. The second records a request by method and URL. Both end in a token naming the policy rule and the engine.